When an MCP (Model Context Protocol) client calls a tool such as `get_forecast` on a Rust server, it sends arguments that the tool's code has to receive. The `rmcp` SDK unwraps those incoming arguments with `Parameters`. The item is found under the `wrapper` module of `handler::server`, and it can be imported together with its neighbors:

```rust
use rmcp::handler::server::{router::tool::ToolRouter, tool::schema_for_output, wrapper::Parameters};
```